**Relocating cargo after the sandbox was set up**

A graduate student moves his cargo directory to a new folder in his Windows profile a week after setting up sandbox access. The new location is not offered to sandboxed builds, and he also wonders whether a store he relocated earlier loses protection once he unsets its variable.

The Anthropic Sandbox Runtime's profile read grant (Windows alpha) reads variables that move credential stores, such as `CARGO_HOME`, from the environment `srt-win profile grant` runs in. It records them as `env_exclusions` in `srt-win profile status`. No later run drops them: not when the variable changes or goes away, and not with `--replace-excludes`. They stay protected until the grant is forgotten.

A variable set afterwards takes effect at the next grant. Until then his moved cargo home is not offered as `CARGO_HOME`, which the status reports under `env_withheld`. With all sandbox sessions closed, he runs:

```
srt-win profile grant
```